**Which schema libraries work for MCP App tool input**

Picking a schema library for an MCP App's tools comes down to one requirement: the library has to implement Standard Schema and produce JSON Schema output. zod qualifies from version 4.2 onward. A schema object built with such a library, for example `z.object({ name: z.string().describe("The item to add") })` in TypeScript, is what the view's script supplies as the input schema when it registers an app tool (an action Claude can take in the open app) through `app.registerTool` in the MCP Apps SDK.